Amara teaches a coding bootcamp and wants to show students how to write tests first when an AI tool does much of the typing. She needs to know what the first request should be and what to expect right after it.

The test-driven development example in Anthropic's guide "Scaling agentic coding across your organization" sets the order. Step 1 is "Define requirements with Claude Code", and it does so by asking for tests. The guide shows the request this way:

```
claude-code --task "Create comprehensive tests for a user authentication system with registration, login, password reset, and JWT token management"
```

Step 2 is "Run tests (they should fail)". Failure is the expected result at that point because the implementation doesn't exist yet. The guide's command for this is `pytest tests/test_auth_system.py -v`. Amara can tell her class that failing tests at Step 2 mean the exercise is going as planned.